Tool calls running with no verdict from your AI security server can point to one of three Inference hooks switches in a Claude Enterprise organization. **Enforce verdicts** must be on, or tool call checking does nothing. **Check prompts and tool calls** must also be on, or the tool call switch appears off and is locked. The third is that switch itself, **Validate tool calls**, which makes the tool calls in every Claude response wait for the server's verdict before they run.